nCino Mortgage Admin MCP, a Claude marketplace plugin for administering nCino Mortgage users and org structure, gives destructive actions special handling. Its listing says such actions are flagged so that Claude prompts for confirmation before they run. The order matters in that description: the confirmation prompt comes first, and the destructive action is executed afterward.